**Making session budgets work with custom model IDs**

Budgets on a self-hosted Claude Managed Agents server require a price for every model that the session uses. The gap appears with IDs that an operator added or mapped and that don't start with the ID of a known model. Supplying quoted prices in US dollars per million tokens under `pricing.models` in the settings file closes it, shown here in YAML flow style:

```yaml
pricing: { models: { acme-sonnet: { input: "3", output: "15" } } }
```